`retrieveMetadata` and `download` both take a file ID, yet they return different things in the Claude API TypeScript SDK. The first describes the file through fields such as `filename` and `size_bytes`. The second delivers what is inside the file, read from its response with `arrayBuffer()`. Both sit on `client.files`, need SDK 0.119.0 or later, and use no beta header. The Files API they belong to is absent from Amazon Bedrock and Google Vertex AI.

```typescript
import Anthropic from "@anthropic-ai/sdk";

const client = new Anthropic();
const id = "file_011CNha8iCJcU1wXNR6q4V8w";
const meta = await client.files.retrieveMetadata(id); // description
const response = await client.files.download(id); // content
const content = Buffer.from(await response.arrayBuffer());
```